**`/schedule` and MCP servers in Claude Code**

`/schedule` received a clearer explanation in Claude Code 2.1.251, released August 28, 2026. It had shown a bare "No MCP connectors" message, and it began stating the actual constraint instead. The constraint is that MCP servers configured in Claude Code can't be attached to cloud routines. The release improved the wording of the message and left the limitation in place.